Session endpoints in the Compliance API return transcripts for Claude Enterprise organizations, with four exclusions. The first is Claude Code sessions authenticated with a Claude Console Developer API key or run through a third-party cloud platform. The second is Claude Code cloud sessions, unless they belong to a project in the new projects experience. The third applies in organizations with HIPAA readiness enabled, where local sessions (those on users' machines) from products other than Cowork and Claude Code are left out. The fourth is local sessions for which zero data retention (ZDR) is in effect.